**A job still in flight when the rewrite starts**

A mapmaking service must simplify a conversation in which a terrain tile render is unfinished and an earlier one delivered its output two turns late. The goal is a history in which every tool call has one answer.

For async tools on the Claude Messages API, turning async calls into ordinary ones goes like this:

1. End each running call, either by waiting for its final result or by ending the call yourself.
2. Replace the call's first result in `messages` with one final result holding the output that Claude should keep, without any text saying that the call is running.
3. Delete the call's late results, and drop any `user` message left empty.
4. If `messages` now end with a response from Claude, add a `user` message after it.

These edits invalidate the prompt cache from the first edited message on, and responses with thinking blocks can fail the prefix check.